**Showing Claude Code agent team teammates in split panes**

*My agent team's teammates all appear in one terminal pane. Can each get its own split?*

That single-pane layout is the default of `teammateMode`, the Claude Code setting that picks where teammates are displayed. It takes four values:

- `"in-process"` (default): teammates run in your main terminal pane.
- `"auto"`: split panes if you're inside tmux, or inside iTerm2 with `it2` on your `PATH` or tmux installed; otherwise in-process.
- `"tmux"`: split panes on macOS, Linux, or WSL, using tmux or iTerm2 according to what's detected from your terminal.
- `"iterm2"`: native iTerm2 split panes via the `it2` CLI.

If you move between terminals, `"auto"` falls back to the main pane wherever those conditions aren't met.